Priya has been asked to speak on behalf of the Anthropic SDK for Rust project at a local programming meetup. She knows there are rules for how people behave in the project's GitHub repository, and she asks whether those rules stop at the website or follow her to the stage.

They follow her. The Code of Conduct in anthropics/anthropic-sdk-rust sets its scope in two parts. First, it applies to all project spaces, including issues, pull requests, discussions, and any other communication channels associated with the project. Second, it "also applies when an individual is representing the project in public spaces."

Because Priya would be representing the project in public, the second part covers her talk. When she later answers follow-up questions in an issue or a discussion thread, or reviews a pull request (a proposed code change), the first part covers those exchanges.